**Q: A colleague's Claude Managed Agents code has a session budget of "2500" USD. Are we really allowing $2,500 for one session? And do workflow runs sit outside that?**

The cap is $25.00. A Managed Agents (beta) session budget gives its amount as a string in cents, so `"2500"` is $25.00 and `"500"` is $5. In the Python SDK, the argument to `client.beta.sessions.create(...)` looks like this:

```python
budget={"type": "limit", "max_list_cost": {"amount": "2500", "currency": "USD"}}
```

Workflow runs are inside the limit. When the agent has dynamic workflows enabled and starts a run, for example to read dozens of sources in parallel, the cost of that run counts toward the same session cap.